# A conversation between two engineers about append-only history

Maya had just joined a team whose agent runs on `claude-fable-5-1` through the Claude API. She asked Tom why the request builder never edits earlier content.

"Because the model has preserved thinking," Tom said. "Each thinking block we send back goes through a prefix check. If anything ahead of the block changed after Claude produced it, or we left out or moved a thinking block that sat between others, we get a 400: 'Invalid `signature` in `thinking` block. The block is bound to a different conversation.' Sometimes it goes on to say what changed."

Maya pointed out that the message offers an escape: set `thinking.block_binding.prefix_mismatch_behavior` to `"drop_block"`, which takes the beta header `thinking-binding-controls-2026-08-01`.

"It stops the error," Tom agreed. "But `claude-fable-5-1` can then use more output tokens working out reasoning it can't see anymore, and the prompt cache is invalid from the first dropped block onward. We used to rebuild `tools` on every turn. With that pattern, each turn loses the earlier turns' thinking, so the increase comes back every time. Anyone planning to rely on the setting should run evals on their own workload first."

"What did you do instead?"

"Three things. We found the change. We stopped making it, because otherwise brand-new conversations could fail as well, and we now send updates at the end of the conversation. For conversations already running, we keep sending the `system` and `tools` from their last successful request."

"So the history only grows at the end," Maya said.

"Yes. That is what append-only means here, and it's the long-term fix for this error."